**Q: Is there a Claude stop reason where executing the requested tools is flat-out wrong?**

Yes: `schema_enforcement_failed`. The Claude Messages API returns this `stop_reason` in rare cases, when the output doesn't match your schema. Discard the whole response, and don't run any tool calls that it contains. In Python, put the check ahead of your tool dispatch:

```python
if response.stop_reason == "schema_enforcement_failed":
    response = None  # discard it and run none of its tool calls
```

Compare this with `tool_use`, the value that means Claude is calling a tool and your application should run it and return the result. Checking `stop_reason` before looking at the content blocks is what separates the two cases.